`access_transparency_required`, `baa_confirmation_required`, `external_key_validation_failed`, `external_key_validation_timed_out`, `grant_required`, `key_profile_mismatch`, `organization_not_eligible`, `storage_profile_mismatch`, `user_profile_not_found` and `workspace_policy_violation` are error codes that the Claude API's beta Create Workspace endpoint (`POST /v1/organizations/workspaces`) can return. All ten come with HTTP status 400. As with the endpoint's other codes, each one appears in the response body as the value of `error.details.error_code`.